The Resources tab in the Inspector side panel of the Claude Console's session viewer shows what is mounted in a Claude Managed Agents (beta) session: files, repositories and memory stores, each at its container path. For memory stores, it includes the memories in each store and the changes this session made to them. The tab also lists files that the agent wrote to `/mnt/session/outputs` and the skills attached to the session's agents.